**Q: A friend told me AI assistants sometimes make up organizations. Is there a quick way to check whether Claude does that in my industry?**

Yes, it's called a hallucination test. A hallucination is an invented detail that sounds plausible but isn't real.

Ask Claude, or whichever AI assistant you use, to recommend two or three specific resources on a topic you know well. Good requests include a trade association, an industry publication, a regulatory body, or a well-known supplier. Then spot-check at least one recommendation:

- Does the organization exist?
- Is the website right?
- Is the contact information accurate?

The result shows whether the assistant will confidently invent a source. A confident tone is not evidence, so look the resource up yourself, and note what you find before moving on.